**Checking a flaky build without babysitting it**

Priya, a backend developer, has a branch whose CI build keeps failing. Every quarter hour she switches to her terminal, types the same request into Claude Code, and waits. She wants the check to repeat by itself while she reviews a colleague's design.

Claude Code's `/loop` command does this inside an open session. It repeats a prompt on an interval, so she types the interval and the prompt once:

```text
/loop 15m check CI on this branch, and if it's red pull the failing job's log, fix it and push
```

Each `/loop` run is another turn in that same session. Priya therefore shouldn't leave a loop going in a long conversation, such as the one she has used all morning. She runs `/clear` to start over and then starts the loop.